Two operations underpin the Python samples in Anthropic's "Basic workflows" notebook (Claude Cookbook, December 2024, not production code): sending a prompt to the model, and reading the content of a named XML tag from a reply. The routing sample shows both in a row:

```python
route_response = llm_call(selector_prompt)
reasoning = extract_xml(route_response, "reasoning")
```

The first line sends the prompt and the second retrieves the `reasoning` tag's content. Both helpers arrive through `from util import extract_xml, llm_call`. For concurrent calls, the notebook also imports `ThreadPoolExecutor` from `concurrent.futures`.